**Do I need the exact version number to switch models?**

*I can never remember which Opus version we're on these days. Will Claude in Slack reject my request if I leave the number off?*

No number is needed. Claude Tag, available in Slack on Team and Enterprise plans, accepts a model family, such as Opus or Sonnet, in place of a specific version. Write something like this in the thread:

```text
@Claude use the latest Opus here
```

Claude then moves the thread to the newest model in that family that your organization offers. "Newest" is measured against your organization's own set of models. To learn which version you landed on, read the footer of the reply after the one acknowledging the switch.